**Finding `overloaded` where advice was expected**

A value such as `overloaded` or `prompt_too_long` inside an `advisor_tool_result` block means the Claude API's advisor tool (beta) did not obtain advice from the advisor model. Five more values are possible: `unavailable`, `too_many_requests`, `execution_time_exceeded`, `model_not_found` and `max_uses_exceeded`. Each is delivered in the `error_code` field of the block's `content`. The block's own type looks the same as for a successful consultation, so code detects the failure by a content type of `advisor_tool_result_error`.